**Q: I've got the list of tools from my MCP server. Which message runs one of them, and what comes back?**

Use `CallToolRequest`. In the Model Context Protocol (MCP), this is the message the client sends to tell the MCP server "run this specific tool with these arguments." The server executes the tool and replies with a `CallToolResult`, which carries the execution results.

With a GitHub MCP server, for instance, the MCP client in your application's server sends a `CallToolRequest` for the tool that fetches a user's repositories, and the repository data returns inside a `CallToolResult`.

Keep this pair distinct from `ListToolsRequest`/`ListToolsResult`, which is for discovering what tools a server offers. `CallToolRequest`/`CallToolResult` is the pair for executing one.